Some warehouse office computers update slowly, and Amira isn't sure which of them understand a setting she wants to roll out. Her workaround so far has been emailing people to ask what release they have. Her company's bootstrap server, the HTTPS endpoint that returns each user's Claude Desktop configuration, can work this out by itself. Every configuration key in both bootstrap schemas, v1 and v2, carries an `x-availableInVersion` annotation that names the first Claude Desktop release to read it. The app also announces its release on each bootstrap request, as `Claude/<version>` in the `User-Agent` header. Amira can read that header in her handler, compare it with the key's annotation, and vary the response by client version when she needs to.